`slack_channel_enabled` is the `error.details.error_code` that comes with a 400 from the Claude Tag Remove Slack Channel endpoint (DELETE `/v1/organizations/claude_tag/slack_channels/{id}`, beta Claude API). The request is refused this way while `enabled` resolves to `true` for the channel, as a read with `include_inherited=true` returns it. The fix is to set `enabled` to `false` on the channel first. The check guards against removing a channel in use by mistake.